**Replaying stored conversations without losing reasoning**

To keep the model's earlier reasoning when you resend a saved Claude Fable 5.2 conversation, route it through the same account that generated it. A linked account also works. Sending the history through an unrelated account leaves the reasoning out, because the API discards `thinking` blocks for `claude-fable-5-2` that a different account produced. Teams migrating from Claude Opus 5 should check for this if their replays go through a different account.